**`app.downloadFile` and `autoResize`**

`app.downloadFile({name, mimeType, content})` is a widget-to-host method on the `App` class from `@modelcontextprotocol/ext-apps`. It gives an MCP app widget a host-mediated download, with the content supplied as base64. The `build-mcp-app` skill in the `mcp-server-dev` plugin also documents `autoResize`, an option passed in the third constructor argument. Setting it to `true` makes the height of the widget's iframe track the rendered content.

```js
app.downloadFile({name, mimeType, content})

new App(info, caps, {autoResize: true})
```